Classes on a tutoring platform end each term. For every class, the developer had set up a store holding the sign-in details that the study assistant used to reach the class chat tool. Now she is writing the end-of-term job and wants a step that retires each store.

Those stores are vaults in Claude Managed Agents, a beta feature of Claude Platform. A vault holds credentials for MCP servers, the external servers that give an agent tools. The Ruby SDK archives one with a single call that takes the vault ID as its argument:

```ruby
client.beta.vaults.archive(vault.id)
```

The ID is the value beginning with `vlt_` that `client.beta.vaults.create` returned. If she saved it beside each class record, her job can read it back and pass that string to `client.beta.vaults.archive`.